**Starting a Managed Agents session on a single repo from Java**

Suppose an agent should see `https://github.com/org/repo` at `/workspace/repo`. With an agent, an environment and a vault (the store for the GitHub MCP credential) already created, one request in the Claude Managed Agents beta does the job. Build the repository description, then hand it to `.addResource(...)` on the `SessionCreateParams` builder next to the three IDs and the `.asyncTools(...)` setting.

```java
var repo = BetaManagedAgentsGitHubRepositoryResourceParams.builder()
    .url("https://github.com/org/repo")
    .mountPath("/workspace/repo")
    .authorizationToken("ghp_your_github_token")
    .build();

var session = client.beta().sessions().create(SessionCreateParams.builder()
    .agent(agent.id())
    .environmentId(environment.id())
    .asyncTools(BetaManagedAgentsSessionAsyncToolsEnabledParams.builder().build())
    .addVaultId(vault.id())
    .addResource(repo)
    .build());
```